A computed figure and a source projection can disagree, for example because they use a different base year or methodology. In that situation Claude is to lay out how it calculated its number, record the mismatch and its possible causes, show both values when the gap is material, and leave the resolution to the user by flagging it. This four-step procedure comes from the pitch-deck skill, which Anthropic's financial-services repository provides for populating investment banking pitch deck templates.